`get_textpage()` and `get_text_range()` are the two calls that extract text in pypdfium2, the Python binding for Chromium's PDFium library. The first is called on a page and returns a text page object; the second is called on that text page and returns the text. The PDF skill reference in Anthropic's anthropics/skills repository applies them to every page and prints how many characters each one holds:

```python
import pypdfium2 as pdfium

pdf = pdfium.PdfDocument("document.pdf")
for i, page in enumerate(pdf):
    textpage = page.get_textpage()
    text = textpage.get_text_range()
    print(f"Page {i+1} text length: {len(text)} chars")
```